Catching tone drift and positioning gaps before a prospect or investor sees them is what Tribe AI's README claims for the enforcement feature of its Brand Voice plugin. The method is to apply the brand guidelines from the first draft of a press release, marketing page, proposal or sales email. In Claude Cowork the user types the request after the slash command `/brand-voice:enforce-voice`:

```
/brand-voice:enforce-voice Draft a cold email to a VP of Sales at a mid-market SaaS company
```